# Choosing a Zoom Team Chat Sample: A Decision Guide

The Zoom plugin in the `partner-built` folder of Anthropic's knowledge-work-plugins GitHub repository carries a reference file, `samples.md`, inside its team-chat skill. That file analyzes 10 official Zoom Team Chat sample applications and pulls out their patterns and best practices. Every one of the 10 is written in Node.js, so the choice among them depends on experience level and on the kind of integration being built.

**If this is your first chatbot,** open chatbot-nodejs-quickstart (github.com/zoom/chatbot-nodejs-quickstart). The reference marks it "Start here", recommends it for first-time chatbot developers, and gives no other sample a Beginner rating.

**If you want an AI assistant built on Claude,** use zoom-chatbot-claude-sample (github.com/zoom/zoom-chatbot-claude-sample), which the reference recommends for building AI assistants. It uses Anthropic's Claude to produce natural language responses, and it covers Claude API integration, conversation history tracking, context management and optional streaming responses. It is rated Intermediate and listed as best for the LLM (large language model) integration pattern.

**If you need another Intermediate pattern,** five more samples share that rating:

- unsplash-chatbot, for API integration plus a database
- zoom-cohere-chatbot-sample, for Cohere LLM integration
- zoom-cerebras-chatbot-sample, for Cerebras LLM integration
- zoom-team-chat-shortcut-sample, for shortcuts and UI elements
- rivet-javascript-sample, for Rivet SDK usage

**If the project is larger,** three samples are rated Advanced. Choose zoom-erp-chatbot-sample for enterprise integration, task-manager-sample for a full CRUD (create, read, update, delete) application, and zoom-teams-chat-snowflake-sample for Snowflake data integration.